"Append-only" describes how Claude Managed Agents keeps the history of an agent, the versioned object that defines a model, system prompt, tools, MCP servers and skills. Entries can be added to the end of that history, and entries already in it are closed to editing. A developer who changes the agent through `POST /v1/agents/{id}` therefore gets a new version after the existing ones, while every past version keeps the configuration it was created with.